# Toolset blocks in the Claude Messages API: browser, computer and keyboard

The Claude Messages API gives calls to its browser and computer toolsets their own block types. They are gathered under `ToolsetToolUseBlock`, a union with three members. One is the generic `ToolUseBlock`. The other two, `BrowserToolUseBlock` and `ComputerToolUseBlock`, divide further into variants.

The browser side is the larger, with 31 variants. `BrowserNewTabToolUseBlock`, `BrowserListTabsToolUseBlock` and `BrowserNavigateToolUseBlock` are three of them.

The computer side has 17 variants, each named by placing an action between `Computer` and `ToolUseBlock`, as in `ComputerKeyToolUseBlock`. Three names concern the keyboard: Key, HoldKey and Type. Four concern pointer position and the left button's state: CursorPosition, MouseMove, LeftMouseDown and LeftMouseUp. Six are clicks: LeftClick, LeftClickDrag, RightClick, MiddleClick, DoubleClick and TripleClick. Scroll, Wait, Screenshot and Zoom complete the set.

The `key` action, carried by the Key variant, has a small syntax for naming what to press. A "+" joins modifiers to a key, and more than one modifier can be stacked: "ctrl+s" and "alt+Tab" use one, while "ctrl+shift+Escape" uses two. Key names are case-insensitive. Among the supported common names are the arrows "Up", "Down", "Left" and "Right"; the navigation keys "Home", "End", "Page_Up" and "Page_Down"; the deletion keys "Delete" and "BackSpace"; and "Return", "Tab" and "Escape".